**Q: I'm new to this. I blocked a Purview label in Claude, but Claude still told me the name of a file that has it. Is something broken?**

That can be expected behavior. Sensitivity label blocking, in beta for Claude Enterprise plans, keeps Claude from opening blocked content, but some details remain visible. When Claude lists a SharePoint or OneDrive folder through the Microsoft 365 connector, the listing shows a blocked file's name, size, modified time, and link. Claude can't open the file.

Email attachments behave similarly. An email that isn't blocked lists its attachments by name, type, and size, and a blocked attachment appears in that list with the rest.